**A customer's finance lead emailed asking where to monitor what we bill through their Claude organization, and how fresh the numbers are. What do I tell him?**

Send him to the Linked platforms page in the Claude Console, at https://platform.claude.com/keys/linked-platforms. Members of his organization can open it if they have the Admin or Billing role. The page has two kinds of figures for your app, on different schedules. Spend this month, measured against the cap, appears within about a minute. Cost and usage this month refresh every few hours. If he's watching how close your app is to the cap, the first figure is the current one. The page is the customer's view of Linked billing, which is a beta feature of Claude Platform OAuth.